**The nesting that turns on a calendar server's tools mid-chat**

Making an MCP server's tools available from a given point in a Claude Messages API conversation (beta) takes a nested message: a system message holds a `tool_addition` block, whose `tool` is a `tool_definition`, whose `definition` names the server.

```json
{"role": "system", "content": [{"type": "tool_addition", "tool": {"type": "tool_definition", "definition": {"type": "mcp_toolset", "mcp_server_name": "calendar"}}}]}
```

Any `configs` or `default_config` you would set in the `tools` array can go on that innermost object too, because it is the same `mcp_toolset`.